**New to this. Our Claude support bot's user messages are tiny, yet input tokens are huge. Where in the code should I look?**

Search your Claude API request-building code for bulky input that the user never typed. Start with reference material: is product documentation or a manual inlined into every request? For a support bot, that is a natural first suspect.

Next, check media. If users attach screenshots, PDFs or large files, find out whether those enter the context at full size. Both questions belong in a code-based cost profile, which is an estimate of where tokens go made by reading the application's code. Write down what you find for each before deciding which cost lever to pull.